**Two tools, one rate limit group**

*Our platform team's script manages `requests_per_minute` on a Claude workspace, while finance's script manages `output_tokens_per_minute` on the same group. Will they trample each other?*

They won't, provided each script names only its own limiter type. The Rate Limits API treats `POST /v1/organizations/workspaces/{workspace_id}/rate_limits/{rate_limit_id}` as a partial update: a limiter type missing from the `limits` array keeps whatever value it has. If finance sends `null` for `output_tokens_per_minute` when no override is stored, nothing changes. Conflicts arise only when both scripts name the same type, since a resent request replaces any change made in between to the types it names. Both scripts need Admin API credentials, and setting limits is unavailable on Claude Platform on AWS.